**The noise floor check before hill-climbing on a Claude eval**

The noise floor, about `1/sqrt(n·reps)` for a pass-rate over `n` cases repeated `reps` times, tells a developer how small a change an eval can see. Before hill-climbing, meaning iterating on a Claude app against the eval's score, it should be placed next to the improvement the developer would act on. Cases and reps are then budgeted together, up front. Without this check, several paid rounds can go to an eval that could never have shown the win.